Adding a first key to Claude Code's managed settings can turn off other policies, so an administrator in that position should use the procedure titled "Add a key to Claude Code managed settings". One such key is `NO_PROXY`, the list for hosts a proxy can't carry. It mattered after 2027-01-05, when Claude Desktop v20.24353.0 routed the app's own HTTPS Git traffic through the configured proxy and had sessions use that proxy even with a slow-answering script. The proxy in question is the one set by `egressProxyUrl` or `egressProxyPacUrl`.